Lumin, an extension in the Claude marketplace for files and signatures, provides seven tools, given here in the order of its listing:

```
get_lumin_user_information
get_signature_request_on_lumin_by_id
cancel_signature_request_on_lumin_by_id
send_signature_request_on_lumin
get_workspace_list_of_user_on_lumin
upload_file_to_lumin
lumin_markdown2pdf
```

Together they cover user profiles, signature requests, workspaces, document uploads and the conversion of Markdown into PDF. Each tool name contains the word `lumin`.